**Now that AI makes output so cheap, surely questions about a piece's purpose count for less? Anyone can make something passable.**

Claude Academy's AI Fluency for Creative Work course teaches the opposite. It offers two lenses for analyzing a creative practice: the Production Lens, which covers the costs of making work and how technology acts on them, and the Value Lens. As production constraints (Time, Effort and Resources) fall, the Value Lens dimensions matter more, not less. When baseline output is cheap, the differentiator is what the work is for and what makes it specific. The course presents this as a structural observation, and the video in its Production Lens lesson closes on it.